**Fields `type`, `slack_channel_id`, and `id` in a removal response**

`type`, `slack_channel_id`, and `id` make up the JSON that confirms a channel removal in the Claude Tag API, a beta for Claude Enterprise organizations only:

```json
{
  "type": "slack_channel_deleted",
  "slack_channel_id": "slch_011CZkZmRt4vNq8sHbYw2KdX",
  "id": "slch_011CZkZmRt4vNq8sHbYw2KdX"
}
```

In this example, both ID fields hold the same `slch_` value. From that response onward, requests made with the removed channel's ID get `404`.